On Monday morning a data analyst's company Mac refuses to start Claude Code. The error begins `Unable to read managed policy settings.` and mentions `plutil timed out after 5 seconds`. He assumes the company's configuration is corrupt and starts drafting an urgent ticket.

He should launch Claude Code again first. The error means a source of managed settings, the policies his organization deploys, exists but couldn't be read. When the message says `Reading them timed out` or `The read did not finish`, the recommended step is to try again, and to contact the administrator if it keeps happening.

A timeout doesn't prove the configuration is broken. On macOS, a timeout such as `plutil timed out after 5 seconds` can appear even when the managed preferences profile, the macOS form of managed settings, is valid.